`hard_disqualifier_stopped` is a required boolean on the intake form of the claude-for-manufacturing plugin, the form that the `customer-inquiry-intake` skill emits and the `quote-build` skill consumes in Chain 1, RFQ to quote. Its value is true when the constraint check ended the sequence before questions to the customer were drafted. Because the contract marks it as required, every intake form carries it.